**Q: We run Cowork as a third-party deployment and `user.email` never appears in our OTel data. I assumed it was always sent. Is our collector dropping it?**

Your collector is not the likely cause, because Cowork doesn't send that attribute on third-party deployments. The four account attributes (`organization.id`, `user.account_uuid`, `user.account_id` and `user.email`) exist in Cowork's OpenTelemetry events on first-party deployments only. In their place, a third-party export identifies the signed-in user through `enduser.id`, which is a resource attribute. There is also `process.owner`, a resource attribute holding the operating-system login name. It is standard OpenTelemetry process metadata, and it is present on all deployments, first-party and third-party alike.